# Glossary: terms used by the IP allowlist endpoints

These entries define the vocabulary of `GET` and `POST /v1/organizations/ip_allowlist` in the Claude Admin API. The endpoints are in beta and need `anthropic-beta: admin-ip-allowlist-2026-10-22`.

**Admin access.** The value of `enforcement.admin_access.type`, present while the allowlist is on. It describes where admins or owners can open the settings page to undo a bad write: `listed_addresses_only` (from a listed address only) or `any_address` (from anywhere, if the page is available to the organization; verify from an unlisted address first). The alternatives are a credential that can replace the list, used from a still-listed address, and then Anthropic support.

**Broadest range.** The widest network that a request may add: `/8` in IPv4 and `/32` in IPv6.

**Change.** One range added or one range removed. A request may contain 450 of them, and a larger one returns 400 `ip_allowlist_too_many_changes`.

**Intermediate list.** A list saved partway through an edit of more than 450 changes. The client reads, sends up to 450 changes with additions ahead of the removals they replace, and repeats from each response until it reaches the target. Each intermediate list takes effect, so the client's own address belongs in all of them.

**List size limit.** 1,000 ranges.

**Normalized range.** The form in which a range is stored. `203.0.113.5/24` is held as `203.0.113.0/24`, the bare address `203.0.113.5` as `203.0.113.5/32`, and `2001:DB8:0:0::/48` as `2001:db8::/48`.

**Over-limit range or list.** One that already exceeds the size or breadth limits. It is allowed to remain.

**Version.** The `ip_ranges_version` string that identifies a list. Only the ranges determine it, so two identical lists share a version whether the allowlist is on or off.